One wildcard import on the core package of the Claude API Java SDK covers the JSON types and stops there. `com.anthropic.core.*` brings in `JsonSchemaLocalValidation`, `JsonValue` and `JsonField`, while the stream response class is one package deeper and needs a line of its own. That class is `StreamResponse`, in the `http` subpackage.

```java
import com.anthropic.core.*;                   // JSON types
import com.anthropic.core.http.StreamResponse; // one level deeper
```